A document whose shape does not vary is a good candidate for drafting, and a format written into customer contracts has exactly that property. Many customers, particularly automotive and aerospace ones, require the eight-discipline 8D by contract. Both claims come from the reference file of the root-cause-capa skill in the Claude for Manufacturing plugin, which uses them to explain why the 8D suits drafting.